A platform on which human sellers and AI agents cooperate, with the stated aims of driving pipeline and winning more deals, appears among the plugins in the Claude marketplace under the name Nooks. Its listing uses the label "Revenue Agent Platform" for this arrangement of people and agents selling together. Anyone who wants the plugin in Claude can add it from the listing page, whose address is claude.com/marketplace/plugins/nooks.